A retailer runs many small catalog-cleanup jobs as sessions on Claude Managed Agents with Claude Haiku 4.5. A validator rejects a fair share of the output, and the developer assumes that a better pass rate requires a pricier model family.

Claude Haiku 5.5 is worth testing first, as it suits high-volume work with checkable outputs. On Anthropic's Claude Managed Agents task set, Claude Haiku 4.5 as served passed 62% of attempts. Claude Haiku 5.5 at `medium` effort passed 93%. Effort is the setting for how much thinking, tool calling, and self-verification the model does. Token cost per attempt dropped from $0.041 USD to about $0.010 USD, and cost per passed attempt fell about 84%.

Those figures come from one run per model. The developer should work through the migration guide for Claude Haiku 5.5, then use the validator to compare pass rate and cost per passed job on real catalog data.